Turning a natural-language request into a read-only MongoDB `find` query or an aggregation pipeline is one of the tasks covered by the MongoDB Atlas (Managed MCP) plugin in the Claude marketplace. The generation draws on two inputs besides the request itself: collection schema context and sample documents. The skill responsible for this is `mongodb-natural-language-querying`.